**Q: My understanding is that an Anthropic tunnel can only have one active CA certificate at a time, so swapping it means a window with nothing trusted. Is that right?**

No. The documentation for the `anthropic_beta_tunnel_certificate` data source in the Anthropic Terraform provider (public beta) says a tunnel holds at most two certificates that are not archived. The limit is two so that one certificate can replace the other without a gap: the outgoing CA certificate and its replacement can both be attached to the tunnel at once. The cap is stated for certificates that are not archived. You can tell which state a certificate is in from the data source's `archived_at` attribute, which is null while the certificate is still in the trusted set.